`draining`, an Admin API `status.type` value for Amazon S3 buckets, and **Draining**, its Claude Console label, identify customer-owned storage in Enterprise Frontier Safeguards (beta) that no workspace uses now although at least one did before. The organization has to keep the bucket and keep Anthropic's access to it. Anthropic continues its daily check on such a bucket. If that check fails, the status remains **Draining**, and Anthropic usually sends an email about the failure anyway.